The Add RBAC Group Member endpoint of the Claude API (beta, Claude Enterprise organizations only) answers a successful request with HTTP 200. The example response in the API reference holds five fields: the timestamp `created_at`, `email`, `rbac_group_id`, `type` and `user_id`. The `type` value is `"rbac_group_member"`.

```json
{
  "created_at": "2024-10-30T23:58:27.427722Z",
  "email": "user@example.com",
  "rbac_group_id": "rbac_group_012rppKaSVsmTo6NqRDXQXNF",
  "type": "rbac_group_member",
  "user_id": "user_01WxYzAbCdEfGhJkMnPqRsTu"
}
```